The graphing skill in Anthropic's claude-tag-data-viz plugin gives two defaults that concern axis labels. First, x labels are rotated only when they would otherwise collide, and short labels stay horizontal. Second, long category names call for a horizontal bar chart, since they read better in that layout. Both appear among the skill's "Judgement, not flags" defaults, which Claude can deviate from when the data argues for it.